Why would a prompt that was cached at the start of a turn be written to the cache once more when the turn continues? One cause is elapsed time. If the response ran long enough for a 5-minute cache to expire, the cached prompt is gone when the resuming request arrives, and that request performs the write again. Anyone combining prompt caching with Resumable Messages (beta, Claude API) can meet this on long responses.